**`defer_loading`: loading Claude API tool definitions when needed**

`defer_loading` is set on rarely-used tools in a Claude API request and works together with tool search, so that a tool's definition loads only when it is needed. The pairing targets requests that carry many tool schemas or very heavy ones. Its benefit has a threshold: savings begin once the schemas exceed roughly 10K tokens, a size that MCP servers reach quickly. For a smaller tool set, the search step is overhead and the schemas are better sent directly.